Was a setup token ever created for this Claude Enterprise MCP tunnel? If not, there is nothing to revoke or compare. If so, remember that revoking a token doesn't take away a certificate authority (CA) added with it. For each token, then, have an Owner revoke it, print every install's CA fingerprint, and ask the Owner to match the printed values with what the tunnel's page lists under **Certificates**.